**Joining, changing roles and leaving: scripting a member's life cycle**

An internal tool that mirrors staff changes into an Anthropic organization handles three events. An arrival is an invitation addressed to an email. A reassignment is a role update on the member's user ID. A departure is a removal by that ID. The Claude Admin API covers them in Python with `invites.create`, `users.update` and `users.remove`, which live under the beta accessor `client.beta.organization`.

```python
org = client.beta.organization

def on_join(email):
    org.invites.create(email=email, role="developer")

def on_become_developer(user_id):  # "user_..."
    org.users.update(user_id, role="developer")

def on_leave(user_id):
    org.users.remove(user_id)
```